**Q: Whose credentials does an SSH session in Claude Desktop on 3P use for the model: the app's, or whatever is on the server?**

Claude Desktop on third-party (3P) passes the session's credential to the Claude Code engine on the host, unless the host's launcher starts Claude Code or the configured credential kind needs a sign-in on the host.

With a passed credential, model requests don't use the host's AWS profile, SSO cache, or instance or container role, its Azure CLI sign-in or managed identity, or its Google application default credentials. Commands, hooks, and local MCP servers on the host are a different matter: they run as the SSH user and may still be able to use those credentials.